**Finding the credit token in a stream**

The chat widget of a travel agency streams answers from claude-opus-5-6. Its developer wants to hand refused conversations to a second model, but his handler inspects only the opening event of the stream and never sees a token.

He is using fallback credit, a Claude API beta (`fallback-credit-2026-07-01`) in which a refusal can carry a token that a retry on a fallback model redeems. In a streamed response, both token fields arrive in the final `message_delta` event. `fallback_credit_token` is the token, and `fallback_has_prefill_claim` indicates whether the retry can continue the refused response.

The handler therefore has to read the stream through that last `message_delta` before deciding how to retry. If the refusal doesn't qualify for a token, the two fields are `null`. The retry doesn't have to stream, because `stream` can change between the requests.